**Confirming that an MCP tunnel's CA is active**

Confirming that the CA is active is step one of checking a server certificate you issued for a Claude Enterprise MCP tunnel. An Owner looks for the SHA-256 fingerprint of your certificate authority (CA) under **Certificates** on the tunnel's page. The step matters because the OpenSSL checks that follow compare only local files. Skip it only if you added the CA earlier in the same task. A CA that was never added must be added, and one that was revoked or has expired must be replaced.